A backend developer maintains an in-house inference gateway that strips any request or response field it doesn't recognize. After an administrator enabled provider review of risky actions, users' messages began to fail.

The setting is `inferenceGatewayAutoModeServerChecks` (**Server-side Auto mode checks**, since version 4.16336.0) in Claude Desktop on 3P, and it places demands on the gateway. The gateway must forward both the `anthropic-beta` value and `safeguards` (session details such as rules, folder paths and a user name) unchanged. It must also return `safeguard_results` and tool-use IDs unchanged. Without the built-in check, which reviews risky actions until Anthropic ends it, a dropped result can block safe actions.

The developer should let those items pass through untouched. If messages fail, turn off both this key and **Allow Auto mode**, the setting that replaces it for Auto mode, and have users restart.